The pane of Replay Theater, a Claude Code mod that shows the last turn's file edits one step at a time, responds to these hotkeys:

| Key | Does |
|---|---|
| `n` | Next step |
| `p` | Previous step |
| `c` or `Escape` | Close the pane |

Each step is one edit with its diff. The pane's Prev, Next and Close buttons also accept mouse clicks.